An organization's compliance settings are changed by a POST to /v1/organizations/compliance_settings and read by a GET on the same path. For Go programs, the Anthropic SDK anthropic-sdk-go names the write `client.Organization.ComplianceSettings.Update`, whose `body` is an `anthropic.OrganizationComplianceSettingUpdateParams` value. It names the read `client.Organization.ComplianceSettings.Get`, whose sole argument is the context, with neither an ID nor a params value. An `*anthropic.OrganizationComplianceSettings` and an `error` come back from either call.

```go
updated, err := client.Organization.ComplianceSettings.Update(ctx, body)
current, err := client.Organization.ComplianceSettings.Get(ctx)
```